**Strip-and-retry handlers in Claude API middleware**

A strip-and-retry handler is library, proxy or gateway code that catches the preserved-thinking 400 (the Claude API's rejection of a replayed `thinking` block after earlier history changed), removes thinking and resends the request for the caller. Such code must not hide the 400. Whenever it performs this recovery on the caller's behalf, it should log that it did so.